Whether `.parse()` needs `await` after a `.with_raw_response` call in the Anthropic Python SDK depends on the client in use. On `AsyncAnthropic` it does, along with `.read()`, `.text()`, and `.json()`, because that client hands back an `AsyncAPIResponse`. The synchronous `Anthropic` client returns an `APIResponse`, which keeps the `httpx2.Response` in `.http_response`.

```python
from anthropic import AsyncAnthropic

client = AsyncAnthropic()


async def main() -> None:
    response = await client.messages.with_raw_response.create(
        max_tokens=1024,
        messages=[{"role": "user", "content": "Hello, Claude"}],
        model="claude-opus-5-6",
    )
    message = await response.parse()
    print(message.content)
```